**When a reply has several tool calls, do I answer them one message at a time? And what if the tool name is one I don't have?**

Follow the main loop of the Python orchestration-mode example for the Claude API, an agent with Workflow (subagent fan-out) and bash tools. It collects one entry per `tool_use` block in a `tool_results` list:

```python
{
    "type": "tool_result",
    "tool_use_id": block.id,
    "content": output,
    "is_error": is_error,
}
```

The whole list then goes out as a single user message:

```python
self.messages.append({"role": "user", "content": tool_results})
```

An unrecognized name is answered too, with `f"unknown tool: {block.name}"` and `is_error` true. Each user turn allows at most `MAX_MAIN_TURNS` iterations, after which the loop returns "(hit the main loop turn limit before finishing)".